A technical writer, Daniel, wants to know what people have been saying about the export flow in #product-feedback. The question only matters to him, so he'd rather not ask it in front of the whole product team.

With Claude Tag he can ask from his own Slack channel, the one with only him and Claude, and name the other channel:

```text
@Claude summarize the last week of #product-feedback and pull out anything about the export flow.
```

This works because Claude's Slack search covers public channels in the workspace. There is a limit: Claude sees what search finds. To read a channel's full history, Claude needs to be a member of that channel too. The answer stays in Daniel's channel, where later sessions read it.